**`hub_nodes` in the Claude Cookbook knowledge graph guide**

`hub_nodes` is the Python list that decides which entities get a full profile in the Claude Cookbook guide "Knowledge graph construction with Claude". It holds the three nodes of the NetworkX graph `G` with the highest degree, meaning the most connected edges. Only those nodes go through `summarize_entity`, which asks `claude-sonnet-5-5` for a Pydantic profile. Each result is converted with `model_dump()` and saved on the node under the `profile` attribute.

```python
hub_nodes = [n for n, _ in sorted(G.degree(), key=lambda x: -x[1])[:3]]
for node in hub_nodes:
    profile = summarize_entity(node)
    G.nodes[node]["profile"] = profile.model_dump()
```